**Caching tools and conversation history at separate points with Claude**

Parts of a Claude API request change at different rates: the tools may stay fixed while the conversation moves on. A developer can mark the end of the tool definitions for caching and set a second mark on an assistant message midway through the history. A later request that repeats only the same tools still matches the content up to the first mark. Each mark is a prompt caching breakpoint, made with `cache_control` set to `{"type": "ephemeral"}`, and a single request may contain up to four.